# How to request the legacy Claude Enterprise cost report with curl

Get Cost Over Time (`GET /v1/organizations/analytics/cost_report`) returns an organization's cost in USD across a date range. It is one of the legacy Claude Enterprise usage and cost reports. If you are building something new, use `GET /v1/organizations/analytics/cost` in the Usage and Cost Analytics API instead. These steps are for existing integrations.

**1. Check access.** The organization has to be on a Claude Enterprise plan, and the API key has to have the `read:analytics` scope. Put that key in the `ANTHROPIC_API_KEY` environment variable.

**2. Send the request.**

```bash
curl -G https://api.anthropic.com/v1/organizations/analytics/cost_report \
    -H 'anthropic-version: 2026-10-21' \
    -H "Authorization: Bearer $ANTHROPIC_API_KEY" \
    -d 'starting_at=2026-09-01T00:00:00Z'
```

**3. Know what each part does.** The key travels as a bearer token in the `Authorization` header. The `anthropic-version` header is set to `2026-10-21` here, and this endpoint treats it as optional. The `-G` flag makes curl attach the `-d` data to the URL as a query parameter, so the call remains a GET.

**4. Account for the defaults.** Only `starting_at` is set. It marks the inclusive start of the range and must be a timezone-aware RFC 3339 timestamp no earlier than 2026-01-01T00:00:00Z. On the first page it must also fall on a UTC day no more than 456 days before the current UTC day. Because `bucket_width` is absent, it defaults to `1d`, which gives daily buckets. Because `group_by[]` is absent, each bucket reports one combined total. With no `ending_at`, the range ends at the earlier of now and `starting_at` plus 31 days.